**Matching a user's question to stored chunks**

When someone asks "what did the software engineering dept do this year?", a retrieval-augmented generation (RAG) system for Claude has to locate the text chunk that best fits. It converts the question into numbers with the very embedding model that was used on the chunks earlier, not a different one. The vector database holding the chunk embeddings receives that result and looks for the nearest stored entries. The numerical form of the question is the query embedding, as described in Claude Academy's "Building with the Claude API" course.